**Several reasons, one condition: a changed Bash output file**

When the file that holds a Bash command's output, or something on the path to it, stops being what Claude Code originally created, the tool describes the failed check with a short phrase. You might read `not a regular file`, `output file identity changed`, `output symlink was re-pointed`, or `tasks dir moved or linked`. The wording differs, but the underlying problem is the same in each case. Some phrases are followed by a sentence starting `To recover:` and others are not. All of them sit inside the parentheses of the `task output swap refused` message.